A market analyst named Tunde ran the same research routine twice and got two kinds of output. In Cowork, Claude handed him a written report. In the Claude for Excel add-in, it gave him tables of numbers. He wondered whether something had broken.

Nothing had. His routine is a skill, a set of specialized knowledge and workflows that extends Claude, and Claude adapts a skill to the surface it is working in. A research skill may yield a Word document in Cowork and detailed data breakdowns in Excel. Some skills may also work better on one surface than on others, so the place where Tunde starts the task can matter. If he lets Claude work across apps, Claude can orchestrate another app to apply the skill.